**Who gave the Lovable talk at Code with Claude, and what was it about?**

The speaker was Fabian Hedin, Cofounder and CTO of Lovable. His Code with Claude session was titled "How Lovable vibecodes production software at scale", and in it he walked through the systems Lovable built to run Claude reliably at consumer scale. Lovable is a platform that non-developers use to ship production software, and the talk was framed around the engineering needed to operate such a platform. The session's page on claude.com offers a recording to watch.